**The `ci-deploy-bot` example**

The value `"ci-deploy-bot"` appears under `name` in a sample Claude API record for a non-human identity in an organization. In the same record, `"admin"` appears under `organization_role`, and `"service_account"` appears under `type`. These are example values for one service account, with the ID `svac_01SDCCSbTxrXDpWc1phhtcfK`. They come from the example 200 response of `GET /v1/organizations/service_accounts/{service_account_id}`, the beta endpoint named Get Service Account.